Two animations are on a veterinary receptionist's list for the clinic's Slack. One is a tiny wagging tail that colleagues can use as a custom emoji. The other is a larger birthday animation to post as a message. She does not know how big each should be.

The slack-gif-creator skill in Anthropic's anthropics/skills repository, a set of instructions and utilities for making Slack GIFs with Claude, gives a size for each use. For emoji GIFs the recommended dimensions are 128x128. For message GIFs the dimensions are 480x480.

The wagging tail is therefore a 128x128 GIF and the birthday animation is 480x480. Width and height are set when creating `GIFBuilder`, the skill's class for assembling frames. For the emoji:

```python
from core.gif_builder import GIFBuilder

builder = GIFBuilder(width=128, height=128, fps=10)
```

The message GIF would use `width=480, height=480`.